**Keeping long conversations short can invalidate reasoning**

To stay within context, applications often retain only the last N messages, slide a window, summarize on the client, shrink old tool results ("micro-compaction"), cap media, or cut history after a context-length error. Each technique alters messages that the Claude API already received. On Claude Fable 5.1, Opus 5.5+ and other preserved thinking models, thinking blocks after such an alteration can fail the match against their `signature`. The API's own threshold compaction and context editing never count as edits. For a client-side summary, the right fix depends on whether verbatim turns follow it. These paths are reviewed together as history management.